# Five misconceptions about `httpx2` in `anthropic` Python SDK 1.x

Release 1.x of the `anthropic` Python SDK moved its HTTP layer from `httpx` to the fork `httpx2`. The function `httpx2.alias_httpx()` makes `import httpx` and `import httpcore` resolve to `httpx2` and `httpcore2`. Several beliefs about this change are wrong.

**"If tracing broke, I would see an error."** OpenTelemetry's `HTTPXClientInstrumentor`, Sentry's `httpx` integration, `respx`, `pytest-httpx` and `vcrpy` work by patching `httpx`. They still import cleanly, but they stop observing the SDK's requests and nothing fails loudly. Running `httpx2.alias_httpx()` before they or `httpx` are imported brings them back.

**"I need an `httpx2` edition of my instrumentation."** A `*-httpx2` package is not the remedy. Any such name has to be verified as a real, populated release before a project depends on it. The alias is the fix: at the top of the entry point for instrumentation, and in an early pytest plugin for tests.

**"A second call to the alias will crash."** Repeating `httpx2.alias_httpx()` is a no-op. The `RuntimeError` comes from lateness, meaning that `httpx` or `httpcore` was imported before the call.

**"All my error handling must be rewritten."** `APIStatusError.response`, `APIConnectionError.request`, and `.http_response`, `.headers` and `.url` on raw and streaming responses are `httpx2` types with identical attributes. Reading them works unchanged. Only `isinstance` checks and annotations that name old `httpx` classes are affected.

**"My library can alias for its users."** The call changes imports for the entire process and is meant for applications only. A library edits its own imports to `httpx2`.